**When the same tool loop keeps getting rewritten**

Adding a second tool or error handling to a Claude API agent leaves the core cycle unchanged: send a request, inspect `stop_reason`, execute tools, add their results to the history, and go around again. Around that cycle sit `try/except` blocks, `tool_result` dictionaries and a growing `messages` list. The Claude SDKs package all of this, including error wrapping, result formatting and conversation management, in a beta-namespace abstraction called the tool runner.